A public library's cataloging agent searches records with tools while thinking is enabled. Its logs show modest cache writes during tool runs, then a jump in `cache_creation_input_tokens` (the Claude API usage field counting tokens written to cache) each time a librarian types a correction. The developer has hunted for a stray timestamp and found none.

A spike on turns where a plain user message follows tool use is how thinking-block stripping appears. The agent runs on Claude Haiku 4.5. Haiku models through 4.5, Opus models before 4.5 and Sonnet models before 4.6 don't preserve previous-turn thinking blocks. A non-tool-result message removes them from context, and every message after the first removed block falls out of cache and is written again.

Claude Haiku 5.5, Sonnet 4.6 and later, and Opus 4.5 and later preserve those blocks by default, so on them the librarian's correction leaves the messages cache valid.